**Zoom Video SDK BYOS upload fails. Cause?**

Invalid credentials. That is the cause given for a failed upload in the BYOS guide of the partner-built Zoom plugin in Anthropic's knowledge-work-plugins repository. BYOS, short for Bring Your Own Storage, uploads Zoom Video SDK cloud recordings directly to your Amazon S3 bucket, and it authenticates in one of two ways: an AWS access key, or Cross Account Access through an IAM role. The fix is to verify whichever one you configured. Check the Access Key ID and Access Secret Key if you chose the key option, or the IAM role if you chose Cross Account Access.